Two fields tell an agent in the Claude Console where a tunneled MCP server lives: **Subdomain**, which takes the route name (`echo` for the sample server of `/create-docker-mcp-tunnel`), and **Path**, which takes `mcp` since a FastMCP `streamable-http` server answers at `/mcp`. They are filled in after clicking **+ MCP Server** and selecting the Anthropic MCP tunnel. To get there, the user begins a new session and picks **Create new agent** from the agent picker, all under **Managed Agents → Sessions**.